**My test suite passes with zero API errors on Claude Haiku 5.5. Does that prove our coordinate-scaling helper is fine?**

It doesn't, because this failure is silent. If your code rescales point or bounding-box coordinates using another model's image limits, the results can be wrong and no error is returned.

The two limits are the long edge, meaning the longer side of the image in pixels, and the visual-token count. Claude Haiku 5.5 uses the high-resolution image tier, which downscales images above 2,576 pixels on the long edge or 4,784 visual tokens. Claude Haiku 4.5 and earlier Haiku models use the standard tier, which downscales above 1,568 pixels or 1,568 visual tokens.

Update the helper to Claude Haiku 5.5's limits, and test the coordinate values themselves on large images.